A ferry-timetable app winds down its island routes each winter. The developer's shutdown script shelves agent environments, credential vaults and memory stores by appending `/archive` to each path, and she plans to treat notification endpoints the same way.

That will not work for Claude Managed Agents webhooks on Claude Platform on AWS. Environments, vaults and memory stores each have an archive route, but webhooks have none, and the gateway denies unmapped routes. The lifecycle routes and IAM actions she can use are these:

```text
POST   /v1/webhooks        CreateWebhook
GET    /v1/webhooks        ListWebhooks
GET    /v1/webhooks/{id}   GetWebhook
POST   /v1/webhooks/{id}   UpdateWebhook
DELETE /v1/webhooks/{id}   DeleteWebhook
```

To retire a webhook, her script's role needs `aws-external-anthropic:DeleteWebhook`. To register one again in spring, it needs `aws-external-anthropic:CreateWebhook`.